**Offering Join Audio before Mute in a Zoom React call**

The Zoom plugin's full `@zoom/videosdk-react` example offers a mute control only once audio is being captured. A user whose `isCapturingAudio` value is false sees "Join Audio", wired to `toggleCapture`. After capture begins, that spot holds a `toggleMute` button reading Unmute when `isAudioMuted` is true and Mute when it is false. Video has a single button, which runs `toggleVideo()` and reads Stop Video or Start Video according to `isVideoOn`. These values come from two hooks:

```tsx
const { isVideoOn, toggleVideo } = useVideoState();
const { isAudioMuted, isCapturingAudio, toggleMute, toggleCapture } = useAudioState();
```